A log line shows `output_tokens: 0`, `content: []`, `stop_reason: "max_tokens"` and `stop_sequence: null`, yet its `usage` block is complete. In one such `claude-opus-5-6` reply from the Claude Messages API, `usage` also held a `cache_creation` breakdown by cache lifetime (TTL), an `iterations` array whose single `"message"` entry repeated the token counts, `service_tier: "standard"` and `inference_geo: "global"`. This ordinary `message` object with no text is the expected response to a prompt cache pre-warm request, which is sent with `max_tokens: 0` to load a prefix into the cache.